**Everyone says "use Pydantic" for streamed tool input. I'm on TypeScript. Am I out of luck?** *I want to read the arguments of Claude's tool call as parsed values before the call finishes.*

You're covered. Pydantic is one example of a library that can do partial JSON parsing of the `input_json_delta` strings, the JSON fragments that a Messages API stream uses to deliver a `tool_use` block's `input`. It isn't the only route.

The streaming helpers in Anthropic's TypeScript SDK give you access to the parsed `input` incrementally, while it is still streaming. The helpers in the Python SDK do the same. How gradual the updates look depends on the API: by default it buffers each key and value until complete, and a strict tool call's input might arrive all at once at the end of the call.